**Handoff note: what "working" proves during our federation switch**

You are taking over the reporting service midway through its move from a static Claude API key to Workload Identity Federation, under which the Anthropic SDK exchanges our identity provider's JWT for a short-lived access token. Successful API calls can mislead you in two ways, so here is what to check.

*Calls succeed, but federation may not be in use.* `ANTHROPIC_API_KEY` ranks higher than federation in the SDK's credential precedence. A leftover copy wins silently. The CLI command `ant auth status` reports the winning source, and a no-downtime migration runs it twice. I did the first run from inside the workload, with federation configured and the key still set, and the API key won as expected. SDK debug logs serve the same purpose at that stage. The second run is yours: unset the key in CI secrets, the container environment and shell profiles, then rerun the command and confirm that the federation source wins. If the key still wins, look for a copy that is still being injected.

*Calls succeed, but the token endpoint may be unreachable.* Once federation is live, the SDK caches its token and refreshes in two stages. The advisory refresh happens 120 seconds before expiry. If the endpoint cannot be reached then, the SDK goes on serving the cached token, which remains valid for roughly another 90 seconds, so traffic looks normal. The mandatory refresh comes 30 seconds before expiry, and a failed exchange there results in an error, since the cached token is too near expiry to be safe.